**Indirect prompt injection: the term and the defense on the Claude API**

Indirect prompt injection names an attack in which someone hides instructions inside material that a tool later hands to Claude, hoping to steer it somewhere else. The attacker only needs influence over what the tool returns. Webpages, inbound email, user uploads and third-party API responses are all typical routes. Applications on the Claude API should regard such material as untrusted and deliver it within `tool_result` blocks, the blocks that answer Claude's tool calls. It should not be copied into a `system` prompt or into an ordinary user `text` block.